**Q: I edit for a small marketing team, and honestly half my week goes to checking whether drafts sound like us. I already have the copy, so I don't need anything written. Can Claude Cowork just check it?**

Use `/brand-review`, a skill in the Marketing plugin for Claude Cowork. It reviews content against three things: your brand voice, your style guide, and your messaging pillars. It fits your situation better than the plugin's `/draft-content` skill, which writes new pieces, or `/campaign-plan`, which generates a campaign brief. You need the Marketing plugin added to use it, and where an admin manages plugins, it may not be available to you yet.